**I see a `sha256:<hash>:<path>` reference in a tool input but no matching "Text from file" entry in the result. Bug in the Compliance API?**

Not necessarily. In remote session transcripts (Claude Enterprise only), that reference can stand for text Claude sent to a connector through a file, and the tool result normally ends with an entry holding the text. The entry can be absent, for example when:

- the call was denied;
- the user stopped Claude while it was running;
- the text was edited before it was sent;
- the session ran on a self-hosted runner pool.

The reference may also not be connector text in the first place. File uploads and attachments use the same kind of reference and get no entry.